Text documents in a project and files in a project are handled separately when the Claude Compliance API reports something missing. For an ID beginning with `claude_proj_doc_`, the resource is a text project document, and a nonexistent or deleted one triggers the project-document-not-found response, a 404 `not_found_error` with a message such as `No project document found with the provided id.` That response is not the one used for project files.